The Claude Platform example "Build an agent that thinks across tool calls" lists 20 supported models:

- Fable: `claude-fable-5-2`, `claude-fable-5-1`, `claude-fable-5`
- Mythos: `claude-mythos-5-2`, `claude-mythos-5-1`, `claude-mythos-5`, `claude-mythos-preview`
- Opus: `claude-opus-5-6`, `claude-opus-5-5`, `claude-opus-5`, `claude-opus-4-8`, `claude-opus-4-7`, `claude-opus-4-6`, `claude-opus-4-5-20251101`
- Sonnet: `claude-sonnet-5-6`, `claude-sonnet-5-5`, `claude-sonnet-5`, `claude-sonnet-4-6`
- Haiku: `claude-haiku-5-5`, `claude-haiku-4-5-20251001`

Its Python code, in which an agent reasons between tool calls, uses `claude-opus-5-6`.